A trainer showing staff a client review workflow promised that it would request permission before storing anything. During the demonstration, the risk figures appeared and no such request came. A trainee asks whether a step was skipped.

Nothing was skipped if nothing was stored. Under the `/pre-meeting` skill of Anthropic's Claude for Financial Advisors plugin, the permission question concerns saving a new portfolio to the portfolio analytics platform (for example BlackRock Advisor Center), and a run that saves nothing asks nothing. The skill names four such runs: one that analyses a portfolio already saved, one where the platform isn't connected, one with no holdings to build from, and one whose security search failed. The trainer's household already had a saved portfolio, which is the first case, so the analytics could read it without any new write.